A video hosting site's assistant asks the backend to transcode an upload. The job completes, and the developer now has to report the outcome so that it's matched to the specific request the agent made.

Claude Managed Agents (beta) has an event for this. When the agent calls a custom tool, one that the developer's code runs, the session stream delivers an `agent.custom_tool_use` event. The client answers with a `user.custom_tool_result` event, putting that event's `id` in `custom_tool_use_id`. In the Python SDK, with `client` as an `Anthropic()` instance:

```python
def send_result(call_id: str, text: str, is_error: bool) -> None:
    client.beta.sessions.events.send(
        session_id,
        events=[
            {
                "type": "user.custom_tool_result",
                "custom_tool_use_id": call_id,
                "content": [{"type": "text", "text": text}],
                "is_error": is_error,
            },
        ],
    )
```

For a finished job, the call is `send_result(event.id, "Transcode finished.", False)`, where `event` is the tool use event.